A contractor has inherited a cross-platform tutoring app that embeds Zoom meetings, and on her first morning she is reading the Android side to learn how the video library gets started. She finds a setup call with a numeric setting and wants to know whether the value is the expected one.

The Zoom plugin, a partner-built Claude plugin in the anthropics/knowledge-work-plugins GitHub repository, covers this in the native bridge notes of its Meeting SDK React Native reference. The bridge is the native code that sits between the React Native wrapper and Zoom's platform SDK. According to those notes, the Android bridge initializes the SDK through `ZoomSDK.initialize(...)` with `wrapperType = 2`.

So when she checks the Android startup path, the call to look for is `ZoomSDK.initialize(...)`, and the documented value of `wrapperType` is `2`.